`UserMessage` is the Python Agent SDK dataclass for user input. Only `content` is required, and it holds either text or a list of content blocks. The four remaining fields default to `None`: `uuid` is a unique message identifier, `parent_tool_use_id` is the tool use ID when the message is a tool result response, `tool_use_result` carries tool result data passed through unmodified from the Claude Code CLI, and `origin` (SDK 0.2.137 or later) records provenance.

```python
@dataclass
class UserMessage:
    content: str | list[ContentBlock]
    uuid: str | None = None
    parent_tool_use_id: str | None = None
    tool_use_result: dict[str, Any] | None = None
    origin: MessageOrigin | None = None
```